**Amendment 6 (run1-toml)**

Amendment 6 is the fix that the run1-toml difference report, part of Anthropic's code-migration-kit-with-claude-code, queued for the `isTable` defect in Translation A, the rulebook-guided TypeScript port of toml 0.10.2's encoder. The report traced the defect to a gap in the inventory. Its rows asked for a "plain-object guard" but then specified the guard as an exclusion list ("not a tz.ts class instance"), which is not a plain-object test. The report described the resulting misclassification as unreachable in decoder-produced data and wrong for user-supplied data.